The AWS MCP Server, a managed server that gives agents access to AWS through MCP, has its API calls logged by CloudTrail. According to its Claude marketplace listing, "CloudTrail logs all API calls for audit visibility." The logging covers every API call made through the server, and its stated purpose is to make those calls visible for audit.